**My script for changing API key status through the Claude API just came back with a 403. I figured a 403 is a 403, so is there any point digging further?**

There is, because Update API Key (`POST /v1/organizations/api_keys/{api_key_id}`) lists two separate error codes under HTTP status 403: `api_key_requester_unconfirmed` and `sandbox_egress_restricted`. To see whether you hit one of them, have your script print `error.details.error_code` from the response body, which is where the endpoint places its specific codes.

The endpoint may also return the general HTTP errors that apply to any Claude API method, so let the script handle a response that carries neither of these two codes.